Reporting an aborted job to Claude should make clear that nobody knows how it would have turned out. For async tools on the Claude Messages API, where slow calls are first marked `"running"`, the closing words for that report are `This tool call was stopped before it finished. Its outcome is unknown.` Ahead of them go an identifier for the work, such as the job ID, and after the identifier any output that hasn't been sent so far. The whole string is the `content` of the call's `failed` `tool_result`.